**When the context fills up, condensing is one choice of two**

A developer's agent harness for a pharmacy shelf-label generator does the same thing whenever Claude's context window is cleared: it compacts the earlier context and carries it into the next window. She assumed a long task had no other way to continue.

Starting a brand new context window is worth considering in place of compaction. Claude's latest models are extremely effective at discovering state from the local filesystem, and in some cases relying on that ability is preferable. Her project directory already holds notes, a test-status file and a git history for Claude to read.

A fresh start needs prescriptive opening instructions, such as:

```text
Call pwd; you can only read and write files in this directory.
Review progress.txt, tests.json, and the git logs.
```

With those lines, Claude knows where it may work and which records to read first.